A research preview tunnel is an MCP tunnel in claude.ai whose page shows a **Beta** badge, shows a **Beta token**, or has no **Connect tokens** section. Any one of the three signs identifies it. The Claude Enterprise troubleshooting instructions for MCP tunnels cover this kind of tunnel only when it runs release 3.0.0 or later. With an older release, follow the procedure for upgrading from research preview, or contact your Anthropic account team.